**Better, or broken? How the single-agent-loop-kit frames a comparison**

Step 1 (Baseline) of the skill in Anthropic's single-agent-loop-kit holds that each comparison between agent designs answers two questions. The first is whether the change made things better, and the score, latency and token numbers settle it. The second is whether the change broke something, and it gets an answer only where the eval has a task placed to notice the break.

The skill names the dropped handoff as the usual failure. Each change in its plan alters how agents pass work to one another, and the common result of a bad change is that the second agent never receives what the first one found. An eval catches this only on a chain of agents for which it has a task, so before any change the skill confirms that every chain used in production has one.

Eight further breaks are listed in a "Break map" table in `PLAN.md`, the kit's plan file: lost rule, shortcut, wrong pick, unwanted write, lost thread, unhappy path, cost creep and route drift. Claude writes beside each the tasks that would notice it, or "none". A row needs a task only when it applies, so a product with no multi-turn domain needs no lost-thread task. Grading the path (which agent or tool ran) is not an acceptable way to close a gap, because such a check breaks at the next change.

Two of the eight have no task at all and can follow any change. Cost creep occurs when the main agent's context fills with what a subagent kept to itself, or its prompt and tool list grow; it shows in input tokens per task and in the by-agent table of the kit's `compare.py` script. Route drift occurs when an edit to the main agent's prompt or tools sends unrelated tasks through an extra agent; it is read under "Paths that changed" in `compare.py`.